Half a cent of rounding, in either direction, is enough to break a check that compares a Claude Managed Agents session's displayed spend with its session budget. An exact consumption slightly under $5 can be reported as $5 while the agent keeps working, because enforcement uses unrounded amounts. Two signals are dependable for a budget pause: a 400 in response to `user.message`, and `stop_reason: budget_reached`. The rounded value to avoid testing is the reported `list_cost`.